**Q: Security wants an inventory of listening sockets for the self-hosted Claude Managed Agents server. What goes on it?**

Three listeners, of which only the first is on by default:

| Listener | Default state | Default address |
| --- | --- | --- |
| API requests, plus the console webpage unless you turn it off | On | `127.0.0.1:8400` |
| Prometheus metrics | Off | `localhost:9464` |
| Egress gateway listener | Off | Port 8410 on every interface |

At those default addresses, only the same machine can reach the first two. To move the API address and port, set `server.addr`; the console shares that address and port. The third listener serves the egress gateway, an optional proxy between your sandboxes and the internet.